A `clear_at: "next_user_message"` system message is used chiefly as a per-turn reminder in a tool loop. In the Claude Messages API it is called turn-scoped, is in beta, and needs the `mid-conversation-system-clear-at-2026-08-21` header. Whenever the model should see the reminder, append it after the `user` message containing the `tool_result` blocks. Claude Sonnet 5.5 might ignore a reminder repeated after every tool result, so it should get them less often.

```json
{
  "role": "system",
  "clear_at": "next_user_message",
  "content": "First privately list what you need next; then request every item that doesn't depend on another's result in this one response."
}
```